A 24-item checklist shapes the fact card written for each key trial, and a second agent then checks the card's numbers. That is phase 2, called Trial cards. It follows phase 1, Registry, in which related trials from the user's records are ranked. After it comes phase 3, Research, where questions are answered from the user's files and the key numbers are re-derived. These are the first three of five phases in Clinical Trial Forecast, a skill in Anthropic's `anthropics/life-sciences` repository.